A customer-managed encryption key attached to a Claude Platform workspace leaves a trail on your side of the setup. From the point at which the key takes effect, the calls that Anthropic makes to it show up in your cloud provider's audit log. This applies to CMEK keys such as one created in AWS KMS and attached on the Data retention page of the Claude Console.